Priya manages a small bakery chain and already uses Claude to draft supplier emails. She wondered whether Claude could also give her a working spreadsheet, and where in the product such a thing would belong.

Claude Sheets is the answer to her question. Anthropic announced on November 10, 2026 that Claude Sheets was available in beta. The announcement lists it under the Claude product as part of the Artifacts feature. With Claude Sheets, Claude builds a spreadsheet from a prompt, with tabs and formulas, and the user, their team and Claude edit it together.

Priya should note the status: the November 10, 2026 release was a beta, and Anthropic described its spreadsheet functions as simple for now. The beta is offered on all paid Claude plans, on web, desktop and mobile.